**Q: Writing unit tests for my Claude tool handler. Which assumptions about a strict tool call can I safely build them on?**

Two, and both depend on the stop reason. A strict tool is one whose definition sets `strict: true`. When a Claude API response stops with `tool_use`, each strict call's `input` strictly follows the tool's `input_schema`, and its `name` is always valid, meaning it belongs to a tool you provided or to a server tool.

Add tests for the other endings as well. On models later than Claude 5.5, a response can in rare cases stop with `schema_enforcement_failed`; discard that response and run none of its calls. When streaming, execute calls only if the stream ends with `message_stop` and the stop reason is `tool_use`.